Authorization server binding in the Model Context Protocol (MCP), revision `2026-07-28`, determines what a client does when the authorization server changes, a change detected via updated protected resource metadata. Clients that use pre-registered credentials, or that persist credentials from the deprecated Dynamic Client Registration, MUST NOT reuse client credentials from a different authorization server. They MUST re-register with the new authorization server. Client IDs based on Client ID Metadata Documents are the exception and need no re-registration.